For zero data retention (ZDR), the status of interleaved thinking on Claude Platform is Eligible, and the endpoint that this applies to is `/v1/messages`. The eligibility is not unconditional, because restrictions apply to Covered Models. Interleaved thinking is the feature in which Claude reasons about a tool result before it makes another tool call or gives its answer.